**I put ENABLE_BETA_TRACING_DETAILED=1 in my project's settings and Claude Code shows no hook spans. What's wrong?**

The location is the first problem: Claude Code ignores this variable in project and local settings. Detailed beta tracing also needs a second variable. Set `ENABLE_BETA_TRACING_DETAILED` to `1` and set `BETA_TRACING_ENDPOINT` to your OTLP/HTTP collector endpoint; the endpoint variable is likewise ignored in project and local settings, so move both elsewhere.

One more condition applies to interactive CLI sessions: your organization must be allowlisted for the beta. Once these requirements are met, detailed beta tracing adds content-bearing span attributes and the `claude_code.hook` span, which is the one you were looking for.